**Q: Numbers, please. What results did startups report from Claude Tag?**

Anthropic's "The Claude Tag guide for startups" (November 13, 2026) gave six headline examples from the startups it interviewed about using @Claude in Slack:

- One pull request (PR) was open 21 minutes after the Slack mention.
- A total of 134 pull requests were merged from Slack threads.
- A daily end-of-shift update took 5 minutes, down from 1 hour.
- A client ask became a no-code solution in under 1 hour.
- A Slack question reached production in 2 days.
- Recurring reporting prep went from days to hours.

The guide presents these as examples from the startups the authors spoke with.